The `cold-start-interview` skill of the ip-legal plugin in anthropics/claude-for-legal tells Claude to open with a "fork-first" preamble, so called because the choice between two setup paths comes first. The preamble is kept to 3-4 short lines, and Claude asks quick-or-full before anything else: a 2-minute quick setup or a 15-minute full setup. It also tells the user that upgrading is possible at any time with this command:

```
/cold-start-interview --full
```